**Briefing: why Anthropic moved to agentic CI**

*The pressure.* Sachin Malhotra, an engineer on Anthropic's Continuous Integration (CI) team, reported on August 18, 2026 that Anthropic's software engineers on average shipped 8x as much code per quarter as they did from 2021 to 2025.

*The constraints.* He said the quality bar had stayed high. Every PR has a named human owner, every change requires approval to merge, and every change passes through the same set of CI gates.

*The argument.* Given that volume, Malhotra concluded that "the only way to keep up with agentic coding is agentic CI." His team uses Claude Tag in Slack as on-call first responder for CI/CD failures, and two further agents extend the approach.

*Agent for rollouts.* Most of the team's deployments sit behind a feature flag. Malhotra created a separate agent in Claude Code that holds his permissions and can carry out progressive deployment behind each flag. The first stage of a rollout usually has Claude managing canary traffic, monitoring for issues and ramping a given flag up or down automatically.

*Agent for status.* The team built ci-weather to convey the overall picture across multiple incidents. It gathers information from each incident Slack channel, build metrics, merge queue stats and deploy lag, then publishes a newsroom-style report in one public channel that anyone in the company can read. Engineers consult it, rather than messaging the CI team, to learn whether to hold their merges or what's wrong with CI.

*The reported effect.* By Malhotra's account, Claude had absorbed the tedious parts of his job, the after-hours disruptions and the incident communications. That freed him to work on medium- and long-term architectural changes that improve system reliability.